**Is anything on the Claude API flat-out incompatible with async tools?**

I'm auditing our integration before switching slow tools over.

**Answer:** Two features are. With async tools on the Messages API, you answer a slow call with a `tool_result` whose `status` is `"running"` and send another result for that call later (a late result).

The first is batch processing: inside a batch, any request that includes the wait tool or a `status` field ends with an `errored` result. The second is compaction on demand: setting the `compaction` parameter returns a 400 error when `messages` holds a running result or a late result. Finishing the work doesn't lift that restriction, because it still applies after every call has ended. Compaction at a token threshold, the `compact_20260112` edit, is a separate feature and is supported.